Several teams at a consultancy keep their Claude Code marketplace file in different folders of their repositories. Lena, who writes the managed policy, expects to need a separate allowlist line for each location.

She doesn't, provided she uses an owner wildcard, a `github` entry such as `"repo": "acme-corp/*"` (Claude Code v2.1.223 or later). The `path` field names the marketplace file's location in the repository. For wildcard entries in `strictKnownMarketplaces`, `path` is handled more loosely than for exact entries: omit it, and any path inside the repository matches. If Lena adds a `path`, the entry accepts only that exact value:

```json
{ "source": "github", "repo": "acme-corp/*", "path": ".claude-plugin/marketplace.json" }
```

On the blocking side, a wildcard entry in `blockedMarketplaces` that has no `path` blocks all paths of the repositories it matches.